**Q: Code review question. A teammate wrote `rows.get(name, False)` in Python over the Compliance API's effective settings rows. Harmless default?**

That default will misreport organizations. The effective organization settings response has no fixed set of rows, and the list varies by organization. A row is left out when the organization's administrators cannot change the setting, either because Anthropic policy controls it or because it is not available to that organization. Absence means "not controllable by this organization's administrators", which is different from "off".

Keep a third state:

```python
rows = {row["name"]: row["value"] for row in body["settings"]}

if name in rows:
    status = rows[name]
else:
    status = "not controllable by this organization's administrators"
```

Here `body` is the parsed JSON response and `name` is the setting being checked.